**Can't I just raise the proxy timeout?**

*The proxy in front of our Claude apps gateway returns `504` after long thinking pauses, on an upstream that isn't `provider: anthropic`. A longer proxy timeout should solve a timeout error, shouldn't it?*

On its own, it won't. After Claude Code ends a stream that has carried only pings since its first response event, it re-sends the request without streaming. Those requests are also bound by Claude Code's own wait, which is 300 seconds by default. A reply that takes longer than that still fails, however generous the proxy's timeout is. Raise `CLAUDE_STREAM_IDLE_TIMEOUT_MS` in a gateway policy instead, with a value that keeps the original stream open through your longest thinking pause.